**Q: I've got a non-zero Check (T) on the Running Token Reconciliation tab of my TRES Ledger Reconciliation report. That means the blockchain disagrees with our books, doesn't it?**

A: Not on that tab. According to the playbook in the TRES Finance plugin's `tres-report-analyzer` skill, a non-zero Check (T) on Running Token Reconciliation means that Opening + Inflows - Outflows - Fees does not equal Closing for that asset. On-chain versus book differences are what the Historical Token Reconciliation tab shows. The Running Fiat Reconciliation tab applies the running test in fiat, where a non-zero Check ($) means the fiat flow does not balance. Claude reports passing versus failing counts for both running tabs, plus the total fiat gap for the fiat tab.